Bad parameters sent to the code execution tool are reported in the body of the Claude API response, so an application has to inspect the content blocks to notice them. This applies to programmatic tool calling, where Claude writes code that calls your tools from a container using `code_execution_20260120` or a later version. Find the `code_execution_tool_result` error block and read its `error_code` field, which in this case is `invalid_tool_input`.